The `result` field of a `span.outcome_evaluation_end` event reports the verdict of one grading pass in Outcomes, the Claude Managed Agents (beta) feature in which a grader agent checks a writer agent's work against a rubric. Four values are terminal and mean the loop has ended: `satisfied`, `max_iterations_reached`, `failed` and `interrupted`. The value `needs_revision` is not terminal. After that verdict the writer revises the artifact and another grading pass follows.